**Sorting four Claude Haiku IDs into keep and delete**

*Our env files mention four different Haiku models and nobody remembers why. Which ones still work on the Claude API?*

Two can stay. `claude-haiku-5-5` and `claude-haiku-4-5-20251001` are Active, meaning fully supported and recommended. Their tentative retirement dates are not sooner than October 7, 2027 and not sooner than October 15, 2026, respectively.

The other two were retired on Anthropic-operated platforms, which include the Claude API, so requests to them fail. `claude-3-5-haiku-20241022` was deprecated on December 19, 2025 and retired on February 19, 2026. `claude-3-haiku-20240307` was deprecated on February 19, 2026 and retired on April 20, 2026.

For an environment that targets a partner-operated platform such as Amazon Bedrock, check that platform's model tables, because it sets its own dates.